Checking conversion tracking on X Ads (Twitter Ads) can involve comparing the events a business has confirmed with the events the platform reports, using matched dates for both. Claude is also told to work from sanitized summaries to confirm the event name, account, intended trigger and first/last observed occurrence. These steps are set out in `x-ads-conversion-qa`, a skill in the X Ads - Automations.app plugin on the Claude marketplace.